**Lab exercise: watch for a `compaction` block with the Anthropic Python SDK**

*Goal.* Enable threshold compaction, the beta Claude Messages API feature that summarizes older context automatically at a token count, and predict its behavior.

*Setup.* The Messages API leaves this feature off until a request asks for it. Opting in takes two things: the beta header `compact-2026-01-12` and a `compact_20260112` entry in `context_management.edits`. Run this:

```python
client = anthropic.Anthropic()

messages = [{"role": "user", "content": "Help me outline a gardening guide"}]

response = client.beta.messages.create(
    betas=["compact-2026-01-12"],
    model="claude-opus-5-6",
    max_tokens=16000,
    messages=messages,
    context_management={"edits": [{"type": "compact_20260112"}]},
)

messages.append({"role": "assistant", "content": response.content})
```

*Task 1.* Predict whether this first response from Claude Opus 5.6 contains a summary. It does not, because compaction starts at 150,000 input tokens by default and this prompt is one sentence long.

*Task 2.* Imagine repeating the call, adding a user turn each time, until the input reaches that figure. Write down what the API does during that request, then compare your list with this order:

1. It detects that input tokens have reached the trigger threshold.
2. It generates a summary of the conversation so far.
3. It creates a `compaction` block that holds the summary.
4. It carries on with the response, using the compacted context.

*Task 3.* Explain the last line of the program. Appending the whole of `response.content` keeps any `compaction` block in the history that goes out with the next request. The API then drops all content blocks that come before that block and continues from the summary, so the program needs no code of its own for removing old messages.